Rendering a PDF in the browser is the purpose of Mozilla's JavaScript library PDF.js. Setup in Anthropic's PDF skill reference (`skills/pdf/REFERENCE.md` in anthropics/skills) has two parts: importing the library and pointing it at its worker script, for example `./pdf.worker.js`, a step the reference notes is important for performance. The Apache-licensed package to import is named pdfjs-dist.

```javascript
import * as pdfjsLib from 'pdfjs-dist';
pdfjsLib.GlobalWorkerOptions.workerSrc = './pdf.worker.js';
```